**Q: I always assumed whatever I typed in the Claude in Chrome side panel stayed in that browser. Can I pick up one of those chats on my other computer?**

You can, provided your side panel runs as a Claude Cowork session. In that setup, side panel conversations are saved to your history, and you can reopen them on your other devices. The panel also uses the same interface as Cowork on the web and desktop.

The Cowork side panel applies to Pro, Max, Ultra, and Team plans. On Enterprise plans it applies once an admin has enabled Claude in Chrome and Cowork in the cloud for the organization; before that, Enterprise users get the classic side panel.